**How do I keep inference in the US on Claude Models on Google Cloud (Anthropic managed), and does it cost more?**

Set `inference_geo: "us"` on each request. It is a per-request setting, so every call that should use US-only inference must include it in the request body:

```json
{
  "inference_geo": "us"
}
```

That snippet shows only the one field; send it with the rest of your usual request. Don't try to get the same result by changing `ANTHROPIC_GOOGLE_CLOUD_LOCATION`, which defaults to `global` and should stay there. As for cost, US-only inference carries a 1.1x price multiplier, the same one that it has on the Claude API. The multiplier alone doesn't tell you this platform's per-token prices, so don't assume that first-party prices apply.